Ingrid, a freelance developer, spent the morning with her AI assistant chasing a date-formatting bug in a museum's ticketing site. The bug is fixed, and she now wants to start on an unrelated newsletter signup form without the long back-and-forth about time zones still sitting in the conversation.

Claude Code has a command for starting fresh:

```
/clear
```

The `/clear` command clears the conversation history and resets the context, meaning the material Claude is working from in the conversation. After running it, Ingrid can begin the signup form as a new task, for instance by asking Claude to read the files relevant to that feature. Project details she wants Claude to keep knowing belong in CLAUDE.md, the file that Claude Code automatically includes as context in all future conversations.